**Is there a way to get healthcare pricing data into Claude without exporting spreadsheets myself?**

One option is Turquoise, a plugin listed in the Claude Marketplace on claude.com. It connects Claude to Turquoise Health's healthcare pricing data, which is proprietary to that company. The listing's tagline is "Query Turquoise's proprietary healthcare pricing data", and its description says that connecting Turquoise to Claude lets you explore that data. The listing page carries an "Add to Claude" button. Once the plugin is connected, the pricing data comes from Turquoise Health, and Claude is where you query and explore it.